# The two arms of a Claude Code plugin eval

A plugin that passes its tests has not necessarily contributed anything, since Claude might have produced the same outcome unaided. For this reason `claude plugin eval` (Claude Code v2.1.269 or later) runs each case twice over by default: one arm with the plugin and one without it. The second arm is the no-plugin baseline. The summary shows it in the `W/OUT` column, the figure `Δ` compares the plugin's runs against it, and the JSON result stores its runs under `cases[].arms.without`. Passing `--ablation none` skips the baseline.

Several results make sense only with the two arms in mind.

First, the baseline lacks the plugin's agents. With the plugin loaded, Claude can dispatch the `code-reviewer` agent of a plugin named `my-plugin` as `my-plugin:code-reviewer`. In a baseline run the same Agent tool call fails with `Agent type '<plugin>:<agent-name>' not found. Available agents: ...`, and the list holds only agents that exist without the plugin, such as the built-in subagents. That error is expected.

Second, a missing comparison usually points to a setup fault. A summary without `W/OUT`, or the failure "ablation requested but no plugin resolved", generally means that the case found no plugin. Adding `plugins: ["../.."]`, the path from the case directory to the plugin directory, repairs it. The exception is a suite in which every case resumes a transcript via `context.history_file`, because such cases default to a single arm.

Third, a small `Δ` can be accurate. When the plugin loaded, `Δ` sits near zero and a `tool_used: Skill` grader (a check on whether the Skill tool was called) fails, the skill's `description` usually isn't triggering on the prompt's phrasing. The author revises the description and runs the same suite again.